**We have one Claude Enterprise MCP tunnel install on Helm and another on Docker Compose. Should healthy connection output look the same on both?**

Mostly, but Helm has one extra sign. On Helm, a pass means that each gateway pod shows `2/2` under `READY`, the `relay authenticated` lines list your route names, and no `at capacity` line appears:

```bash
kubectl -n mcp-tunnel get pods -l app.kubernetes.io/component=gateway
kubectl -n mcp-tunnel logs -l app.kubernetes.io/component=gateway -c tunnel-client --prefix --tail=-1 |
  grep -E "relay authenticated|at capacity"
```

On Docker Compose, only the two log signs apply. Run this in the install's deployment directory:

```bash
docker compose logs tunnel-client | grep -E "relay authenticated|at capacity"
```

A pass shows that Anthropic accepted the connect token. It doesn't prove a current connection or a correct domain and certificate, so test with a tool call once a server has a connector.